Before generating an eval report for a houseplant care chatbot built on Claude, a developer starts a cleanup script. His `results.jsonl` identifies each test case with `case_id`, he never wrote down a list of metrics, and he believes raw files must match the report format first.

The cleanup can be dropped. The hillclimb eval report has a built-in adapter, the component that reads run files from disk, and its `adapter.load()` is forgiving about input. In `results.jsonl`, the case id may be spelled `prompt_id`, `id` or `case_id`. If `_state.json` omits `metrics`, the adapter infers them from the union of `grade` keys.

His confusion came from reading the hillclimb v2 schema as an input contract. That schema describes the `state.json` the adapter produces. It does not describe what the adapter requires from the files it reads.